Anthropic's forward deployed engineering (FDE) team describes human review as something that comes down gradually after an agent launches. According to the team, most agents in regulated work go live with a person checking some or all of their output. The launch also includes an agreement with the business and risk teams on what evidence will allow a move to reviewing smaller samples. This guidance belongs to the rollout-planning step of the team's playbook for taking enterprise agents to production.